The transitional phrase of a patent claim is one of the items that the `/claim-chart` skill in Anthropic's claude-for-legal repository has Claude handle while parsing claims into elements. The skill classifies "comprising" as open, "consisting of" as closed, and "consisting essentially of" as semi-open. According to the skill, the phrase affects whether additional elements that the claim does not recite defeat infringement.